# Questions and answers on the settings in the scvi-tools label transfer reference

These answers concern scANVI label transfer as documented in the scvi-tools skill of the bio-research plugin, in Anthropic's knowledge-work-plugins GitHub repository. Label transfer predicts cell types for unannotated query cells using an annotated reference.

**What arguments does the full pipeline take?**
The pipeline function is `transfer_labels(adata_ref, adata_query, cell_type_key="cell_type", batch_key=None, n_top_genes=3000, confidence_threshold=0.5)`. Only the reference and query AnnData objects lack defaults. It returns the query AnnData with predictions, followed by the reference scANVI model and the query scANVI model.

**How are genes chosen?**
Selection happens on the reference. After `X` is copied to `layers["counts"]`, `sc.pp.highly_variable_genes` runs with `flavor="seurat_v3"` and `layer="counts"`, keeping 3000 highly variable genes unless `n_top_genes` says otherwise. The reference is subset to that list. The query follows the reference:

```python
adata_query = adata_query[:, adata_ref.var_names].copy()
adata_query.layers["counts"] = adata_query.X.copy()
```

**Which confidence cutoff is used, 0.5 or 0.7?**
Each appears in a different place. The `transfer_labels` default is 0.5. The separate confidence filtering example sets `confidence_threshold = 0.7`, treating a `prediction_score` of at least 0.7 as high confidence and anything lower as low confidence, and printing the count and percentage for both groups.

**How long does the query model train?**
That depends on the workflow. Within `transfer_labels` the query model uses `max_epochs=100`. In the scArches example, which extends an existing reference model and trains only query-specific parameters, the call is `scanvi_query.train(max_epochs=200, plan_kwargs={"weight_decay": 0.0})`. Both set `weight_decay` to 0.0.